The moment an Admin API call creates an invite to a Claude Enterprise organization, the recipient is sent an invitation email, but they are not yet a member. They join by accepting, and the invite then reads `accepted`. Should the deadline in `expires_at`, which the server sets, go by first, it reads `expired`. While neither has happened, its status is `pending`.